To send the three beta values that Skills require from Python, a developer joins them with commas into one `anthropic-beta` value and supplies it through `default_headers` when constructing the client:

```python
from anthropic import Anthropic

client = Anthropic(
    api_key="your-api-key",
    default_headers={
        "anthropic-beta": "code-execution-2025-08-25,files-api-2025-04-14,skills-2025-10-02"
    }
)
```

Readers running the Claude Skills Cookbook's notebooks do not need to write this themselves, because those notebooks handle the headers automatically. The cookbook presents the pattern to explain the underlying configuration.